A regional vice president wants every action that his forty reps took last half matched to new opportunities. That is probably too much for path A, the action-first domain match in the roi-attribution skill of the partner-built Common Room plugin. Path A starts from rep actions and finds the accounts that opened deals afterwards, and it handles slices of up to about 150 actions, or 6 pages.

Claude fetches the rows with `commonroom_query_analytics`:

```
metrics: ["actions"]
groupBy: ["action"]
limit: 25
```

The page size stays at 25 because larger pages exceed the response size, and Claude follows `cursor` until the rows run out. When a slice is bigger, the skill has Claude narrow it to one rep, one segment, one month or sequence destinations only, and tell the vice president what was left out.